A git timeout that leaves a fetch with nothing read makes Claude Code's changes pane hold off for at least 10 seconds, and each consecutive timeout doubles the pause, up to a minute. Slow reads cause a pause too. If they exceed 150 ms with the hunks excluded (150 ms being the delay that already groups refreshes), the following fetch triggered by an edit, a command or a moved HEAD is delayed by the time they took, capped at 30 seconds. The built-in panel has no such wait; it belongs to the diff mod, the `/diff` plugin.